**I'm curious who speaks for Asana in that Anthropic webinar on AI agents at scale. Is it mostly theory, or do they talk about what Asana actually went through?**

Asana's speaker in "How Anthropic and Asana transform work at scale with AI agents" is Tony Chang, the company's AI Studio Product Lead, and his part is about Asana's own experience. The webinar's description calls it a real-world journey from early AI experimentation to production-ready AI systems. One of the listed learning topics, "From experimentation to scale," follows the same arc: Asana's evolution from early AI prototypes to the success of AI Studio with agentic workflows. His talk comes first in the on-demand session on claude.com, ahead of Janak Sevak of Applied AI at Anthropic.